Responses from a public library's reference chatbot, which runs on Claude Fable 5.1, began listing entries of type `thinking_mismatch_allowed` after a developer added a beta header to its Messages API calls. She worried that patrons were now getting answers from a model with gaps in its reasoning.

They were not. The requests carried `anthropic-beta: thinking-binding-controls-2026-08-01` but no `block_binding` field. In that mode the Claude API records the preserved-thinking check, which compares each replayed `thinking` block with the system prompt, tools and messages sent before it. On a request that gets no error, each block that failed is listed as `thinking_mismatch_allowed` in the top-level `input_transformations` array. Enforcement stays off and the model receives the same input as before, with those blocks unchanged and billed.

The entries do show that the app edits earlier history somewhere. Each one's `path` points to the affected block in `messages`.